# What Drives a Claude Enterprise Bill

A typical Claude Enterprise agreement charges for two things. The first is a platform fee for each member. The second is consumption, which is pooled across the organization and measured in tokens. Terms can differ between customers, so an organization's own contract is the authority on how it is billed.

Tokens are the small chunks of text that Claude counts while it reads input and writes a response. A long prompt tends to cost more than a short one, and a long conversation tends to cost more than a brief exchange.

The surface a member works in also affects the count. Cowork and Claude Code are agentic surfaces, meaning that Claude takes many steps on its own there. Those steps amount to more work behind the scenes than a single chat exchange involves, so a task on either surface tends to consume more tokens.

Headcount alone therefore does not predict the bill, because consumption drives it too. The pool belongs to the whole organization, so when one group has a heavy month, its usage comes out of the supply that every other group relies on.

Spend caps, the ceilings that admins place on spend, determine whether a single group can actually drain that pool. Claude Enterprise has three cap levels and requires none of them. Any level that an admin leaves uncapped is unlimited.